Bundle plugins are how Claude Tag adds skills, hooks and MCP servers to Claude's sessions in Slack. A Claude Tag Bundle is attached to channels and workspaces, and it can load plugins, with their components, into the sessions there. Putting a plugin on a Bundle is a decision to run code: its hooks and MCP servers run in the sessions that use the Bundle. The Claude Tag API for managing these plugins is a beta that only Claude Enterprise organizations can use.